**What files ship with the hook-development skill, and what do I say to set it off?**

In Anthropic's plugin-dev toolkit for Claude Code plugins, hook-development comes with a core `SKILL.md` and three sets of three resources. The example hook scripts are validate-write, validate-bash and load-context. The reference docs cover patterns, migration and advanced techniques. The utility scripts are `validate-hook-schema.sh`, `test-hook.sh` and `hook-linter.sh`.

Its trigger phrases include "create a hook", "add a PreToolUse hook", "implement prompt-based hooks" and "block dangerous commands".